`"full"` is the default value of `response_inclusion`, a parameter of the Claude API web search tool in `web_search_20260318` and later. Under that default, the response keeps the nested `server_tool_use` and search result block pairs from searches that Claude ran inside code execution. The value `"excluded"` drops those pairs when a code execution call in the same response has completed and consumed them. Switching to `"excluded"` makes the response smaller and leaves token usage unchanged, since Claude reads the output of its code rather than the dropped blocks.

```json
{"type": "web_search_20260318", "name": "web_search", "response_inclusion": "excluded"}
```